Once a year, a community theater's Java app has an unusual job. Its AI assistant normally drafts rehearsal schedules, but for the gala the stage manager wants a single run with different instructions and a trimmed set of tools. The developer's first idea is to edit the assistant, run the job and then edit it back.

Claude Managed Agents (reached in the Java SDK through `client.beta()`) handles this without touching the saved agent. The model, system prompt and tools live on the agent object, and a session can override them. When creating the gala session with `client.beta().sessions().create`, the developer passes the session's `agent` in the `agent_with_overrides` form.

The override holds for that session only, so the next rehearsal session uses the agent's own settings. The agent must still exist beforehand. The Java binding for the override form should be looked up in the Java SDK repository or the docs, not guessed.